A regular expression or a list of allowed values may not look like stored data, yet both are written into a tool's schema, and the Claude API caches compiled schemas without the PHI protections given to messages. Protected health information (PHI) therefore has no place in a `pattern` expression, an `enum` list, a `const` value or the name of a property. The rule covers the `input_schema` of tools that use strict tool use (`strict: true`).